# How to turn a project's `.claude/` directory into a Claude Code plugin

Skills, agents, and hooks that already live under a project's `.claude/` directory can move into a Claude Code plugin with no rewriting. A plugin is a directory that Claude Code loads as one unit, named by a manifest file called `plugin.json`.

Work from the project root, meaning the directory that contains `.claude/`. The `cp` paths below are relative to it. Once built, the plugin can be moved to any location.

**1. Create the structure** next to `.claude/`:

```bash
mkdir -p my-plugin/.claude-plugin
```

**2. Write the manifest** at `my-plugin/.claude-plugin/plugin.json`:

```json
{
  "name": "my-plugin",
  "description": "Migrated from standalone configuration",
  "version": "1.0.0"
}
```

**3. Copy your configuration directories** to the plugin root. Leave out the command for any directory your project doesn't have.

```bash
cp -r .claude/commands my-plugin/
cp -r .claude/agents my-plugin/
cp -r .claude/skills my-plugin/
```

Then run `ls -a my-plugin`. Each copied directory should be listed beside `.claude-plugin`. Hooks are a separate step, because they live in your settings file and go into `my-plugin/hooks/hooks.json`.

**4. Load the plugin for one session:**

```bash
claude --plugin-dir ./my-plugin
```

**5. Check every component under its new name.** Plugin skills and agents carry the plugin name as a prefix. For a skill you used to run as `/deploy`, type `/my-plugin:deploy`. For a subagent named `reviewer`, ask Claude to use the `my-plugin:reviewer` agent. For hooks, trigger the event that each one matches.